An auction house's lot-description writer on Azure is refused every time it asks for Claude access. The developer has confirmed the caller's client ID three times. The decoded Microsoft Entra token shows `ver` as `1.0`, while his Workload Identity Federation rule, which lists the claims a token must carry, was written with v2.0 values.

Two values move in a v1.0 token. The `aud` claim is the identifier URI passed as `resource`, such as `api://<APP_ID>`, and not the audience app registration's client ID. The caller's client ID appears in `appid` instead of `azp`. The two claims never appear in the same token, so a rule matching on `azp` never passes against v1.0.

```json
"match": {
  "audience": "api://<APP_ID>",
  "claims": { "appid": "<CALLER_CLIENT_ID>", "tid": "<TENANT_ID>" }
}
```

The `audience` must be the exact `aud` value from his decoded token.